Harnesses, fixtures and integration tests for the Model Context Protocol (MCP) Inspector V2 are meant to be shared across Inspector Core and the Web, command-line and terminal front-ends. When the Inspector V2 Working Group adopted its charter on 2026-04-11, this item had the status Planning. The group refers to this shared test infrastructure as its testing apparatus.